Devin runs infrastructure for a property-listing site and has a service account key that isn't limited to any one workspace. He needs Terraform to act in the search team's workspace and wonders whether he must get a second key.

He doesn't, provided the key can use that workspace. Some personal keys and service account keys are scoped to the organization. On the Claude API, the Anthropic Terraform provider handles such a key as an organization-level credential when the block omits `workspace_id`. Once the argument is set, the key acts in the workspace named there:

```hcl
provider "anthropic" {
  organization_id = "00000000-0000-0000-0000-000000000000"
  workspace_id    = "wrkspc_00000000000000000000000"
}
```

A key that can't use the named workspace makes the provider stop with an error. With `workspace_id` set, Devin's key can also manage the organization resources that accept this kind of key.